**Decision guide: handling failed contacts in Common Room's contact-actions skill**

After Claude runs an enrollment, call-list push or CRM export under the Common Room plugin's contact-actions skill, it reports counts of Succeeded, Failed and Pending contacts beneath the runId, destination and contact total. A table follows with columns for failure reason, contacts and fix. Claude lists only the reasons the action log actually shows. Each reason leads to a particular remedy.

**Is the action category not allowed?** A workspace admin has to allow it.

**Is the sender not allowed?** Choose another sender that the seller may use.

**Was permission denied?** The seller needs export permission, which comes from an admin.

**Is an email address or phone number missing?** Either skip that contact, or find the detail and save it first.

**Was the provider quota reached?** Wait for the reset, then rerun the failed contacts.

Two of these fixes, the disallowed category and the denied permission, depend on an admin. The other three involve picking a different sender, completing or skipping a contact record, or waiting.

**Should Claude retry straight away?** No. The skill prohibits automatic retries, because repeating an action starts a new run and can enroll contacts twice. Claude instead offers a rerun limited to the failed contacts, and two conditions must both hold before it happens: the cause has been fixed, and the seller has agreed.